**Folder limits across operating systems and SSH in Claude Desktop**

When a member opens an SSH session from a Mac in Claude Desktop, the session takes the Mac's list of allowed folders, because SSH sessions follow the computer they start from. Work done locally follows a similar rule: a Windows computer reads the Windows list and a Mac reads the macOS list. These per-OS lists make up the workspace folder allowlist that Enterprise plan owners manage in Organization settings > Capabilities, a beta control that needs Claude Desktop 4.29.0 or later.